# Advice Column: Fixing UI Bugs from Screenshots with Claude Opus 4.6

**Q:** *Our testers file layout bugs as batches of screenshots. I want an agent on Claude Opus 4.6 to find the cause and patch it. What should I set up?*

**A:** The model is a reasonable pick for the visual half. Claude Opus 4.6, like Claude Opus 4.5, sees better than previous Claude models. Image processing and data extraction are stronger, particularly with multiple images in context, which matches your batches. If the agent later drives the app through computer use, the improvement carries over: screenshots and UI elements are interpreted more reliably. For testers who send screen recordings, break the video into frames and analyze those.

A clipped label may occupy a tiny part of a full-page capture, so let the model look closer. A crop tool, or an agent skill that serves the same purpose, allows Claude to "zoom" in on relevant regions, and testing has found consistent uplift on image evaluations when it can. Start from Anthropic's recipe: https://platform.claude.com/cookbook/multimodal-crop-tool.

A screenshot shows the symptom, while the cause sits in the stylesheet or component. Claude's latest models hallucinate less and answer more accurately from the code, and Anthropic's sample `<investigate_before_answering>` prompt strengthens this with the following rule:

```text
Never make any claims about code
before investigating unless you are certain of the correct answer - give grounded and
hallucination-free answers.
```

Finally, limit the patch. Borrow the scope and documentation rules from Anthropic's anti-overengineering sample. They exclude features, refactoring, and "improvements" beyond the request, so repairing the label leaves nearby styles as they are, and a simple feature arrives without extra configurability. They also tell Claude to add no docstrings, comments, or type annotations to code it didn't change, and to comment only where the logic isn't self-evident.